**Q: In Python I wrote `mcp_message(prompt)` because the TypeScript helper takes a whole list. Did I get the argument wrong?**

You did. TypeScript's `mcpMessages(messages)` takes the list, but the Anthropic Python SDK's `mcp_message(message)` converts a single Model Context Protocol (MCP) prompt message into Claude API message format. Apply it to each item in `prompt.messages`:

```python
from anthropic.lib.tools.mcp import mcp_message

prompt = await mcp_client.get_prompt(name="my-prompt")
response = await client.beta.messages.create(
    model="claude-opus-5-6",
    max_tokens=1024,
    messages=[mcp_message(message) for message in prompt.messages],
)
print(response)
```

In this code, `client` is an `AsyncAnthropic()` instance and `mcp_client` is an initialized MCP `ClientSession` that you manage yourself. A message holding a value that the Claude API doesn't support makes the conversion throw `UnsupportedMCPValueError`.